Support that began on day one and ran from leadership down to the implementation team is what the legal AI company Harvey said it received from Anthropic while deploying Claude on its platform. The collaboration had been "a real delight," in the words of the person who gave that account, Harvey's Head of Applied AI, Niko Grupen.